A game developer lets Claude Code work through build fixes without approving each step by hand. One action doesn't run, and she assumes Claude tried something dangerous. The message has this form:

```text
<model> is temporarily unavailable, so auto mode cannot determine the safety of <tool> right now. Wait a moment and then try this action again.
```

She is using auto mode, the Claude Code permission mode in which a classifier model checks actions before they are approved automatically. This message means the classifier model was unavailable and couldn't produce a decision, so auto mode didn't approve the action automatically. No verdict on the action was reached. The message names the unavailable model in place of `<model>` and the tool in place of `<tool>`. Her next step is to retry after a few seconds. Claude sees the same message and usually retries on its own.